**Q: I listed my memory stores in Terraform and each has a name, an ID and sometimes an ARN. Which one do I use to hook a store up to a session?**

Use `id`. In the `anthropic_beta_bedrock_memory_stores` data source of the Anthropic Terraform provider, each entry in `items` has a read-only `id` String, the unique ID of the memory store. It takes the form `memstore_...`, and it is the value for attaching the store to a session. The other two fields describe different things: `name` is the human-readable name, and `resource_arn` is the ARN of the store. This configuration outputs the IDs:

```hcl
data "anthropic_beta_bedrock_memory_stores" "stores" {}

output "store_ids" {
  value = [for s in data.anthropic_beta_bedrock_memory_stores.stores.items : s.id]
}
```